An orchestra's board chair prefers reading to looking at charts, and he has asked Mateo, the development director, for something in writing before they meet an outside consultant. Mateo's analysis exists only as a gift pyramid in the Claude app, an inline chart of the gifts and qualified prospects needed at each giving tier.

Claude can write the feasibility memo version of that pyramid. It takes each tier's gap, the difference between the prospects the campaign requires and a typical pipeline, and turns it into a paragraph suitable for a consultant or board chair. In the same conversation Mateo types: "Write the feasibility memo version of this pyramid, with a paragraph on each tier's gap." The prospect ratios behind it are sector rules of thumb, so if he knows the orchestra's own conversion rate, he can give it to Claude first.